**I've run Android builds for years and I'm evaluating Replicant MCP. Its Gradle side is only a build tool and a test tool, correct?**

Those two exist, but there are four Gradle tools in total. Replicant MCP, an Android MCP server offered as a plugin in the Claude marketplace, includes gradle-build and gradle-test, plus gradle-list and gradle-get-details. Building and testing with Gradle is one of the abilities in the plugin's listing, and building APKs is one of its stated jobs. The four Gradle tools are part of a set of 14, whose other ten include adb-device, emulator-device and ui-action.